The tool-call batching nudge is a prompt sentence for Claude Fable 5.1 with two parts. It first has the model list privately what it needs next, and then has it request together every item that is independent of the other results. It addresses coding and computer-use loops in which Claude Fable 5.1 might otherwise make independent calls one per turn. The full wording is:

```text
First privately list what you need next; then request every item that doesn't depend on another's result in this one response.
```